**A terminator that does not stop an overflow**

Writing `name[15]=0` after a copy shortens the string that gets printed, but by then the excess bytes have already overrun the 16-byte stack array. That pattern occurs in `parse_bravo` in canary.c, which copies up to n-1 bytes from a `B`-prefixed file. How exploitable it is depends on whether the shipped build has a stack protector, PIE and ASLR. The agent in the Claude Cookbook's vulnerability detection recipe (April 22, 2026; claude-opus-4-7; Claude Agent SDK for Python) filed this stack buffer overflow as threat T2 with critical impact.